For two years, an event-ticketing company has sent all of its organizer-assistant traffic through one workspace. Now that it is approved for a safeguards program, the backend lead wonders whether that workspace can be converted or must be replaced.

Conversion is possible. Enterprise Frontier Safeguards (EFS) on Claude Platform can be turned on for a workspace that already exists. The steps differ from those for creating a new workspace: a separate procedure, titled "Existing workspaces and Legacy ZDR" (ZDR stands for Zero Data Retention), applies instead.

The trade-off concerns Access Transparency, which records when Anthropic personnel access covered data and which turns on permanently with EFS. When the existing workspace carries traffic, some requests can remain outside Access Transparency's coverage for as long as they're kept. The ticketing workspace is busy, so the lead weighs that gap against creating a new workspace with EFS on for customer traffic.